**Q: Weird one. Share chats is enabled for our org, but a colleague can't share a conversation where Claude built a spreadsheet for her. What's blocking it?**

Check your second sharing setting. In the unified Claude experience for Claude Enterprise, where Chat and Cowork are merged, conversations in which Claude did agentic work have a stricter rule. Agentic work includes things like running code or creating files, so building a spreadsheet counts. Such a conversation can be shared only when both Share chats and Share cloud sessions are on. With Share chats on and Share cloud sessions off, your colleague's conversation can't be shared, and the same is true with the settings reversed.